**Losing all, some, or none of the existing thinking**

How much reasoning a conversation keeps depends on which part of the request a developer touches. None is lost when the update arrives as a fresh final message. Some is lost when the message of turn 2 is rewritten: the first turn's thinking survives, while blocks already produced from the second turn on do not. All existing thinking is lost when `system` or `tools` is altered. On Claude models with preserved thinking, such as Claude Haiku 5.5, these results come from the Claude API's prefix check on returned thinking blocks.